**Getting the right organization ID for Claude Desktop's MDM key**

To allow only your organization on managed Claude Desktop devices, you need your Claude organization's ID as the value of `forceLoginOrgUUID`. The UUID that an administrator generates for `deploymentOrganizationUuid` is a different thing and isn't the value to use. Open **Organization settings > Desktop 3P > Connection** and look under **Desktop sign-in**. Both the **Key** and the **Value** appear in the row labeled **Allow only this organization with device management (MDM)**.